So that one teammate can continue from the point where another stopped, Anthropic's on-call Claude, built on Claude Tag, writes summaries on a daily and a weekly basis. Handoff reports meant for human readers on the CI team are produced each Monday. Sachin Malhotra, who described the arrangement in August 2026, set these apart from the record Claude maintains for its own use, a journal called lessons.md.